**Mapping a project's activity to session records**

One thread doesn't always equal one record. In Claude's new projects experience, the conversation and every thread each use at least one remote session, attributed to the project's owner with no agent ID and carrying the project's ID. On-machine threads may show up again as unlinked local sessions. Those threads aside, a session launched for a user by a project session escapes both the `project_ids[]` filter and the project's `chats_count`. The Claude Compliance API (Claude Enterprise) marks conversation and thread sessions with `product_surface` `claude_projects`.